# Two uses for finished agent sessions: security review and dreaming

The `managed_agents` folder of the `anthropics/claude-cookbooks` GitHub repository contains applied cookbooks and guided tutorials that demonstrate Claude Managed Agents, Anthropic's hosted agent runtime, end to end. Two of the applied cookbooks begin after an agent's sessions (its individual runs) have finished. Each converts past work into transcripts and hands them to a dynamic workflow, but their goals differ.

| | `CMA_agent_security_review.ipynb` | `CMA_dreaming_with_a_dynamic_workflow.ipynb` |
| --- | --- | --- |
| What it builds | A review system for finished agent sessions | A small working "dream" |
| Input | Managed Agents, Messages API or Agent SDK logs, turned into transcripts | An agent's finished sessions, exported as transcripts |
| Job of the dynamic workflow | Claude reviews each session | The transcripts are distilled into a memory store |
| Output | A ranked report with quoted evidence | A wiki-style memory store that future sessions mount read-only |

The security review notebook includes a step in which the reader describes each agent's limits. It also accepts logs from three kinds of origin, so sessions run through the Messages API or the Agent SDK can be reviewed alongside those from Managed Agents.

The dreaming notebook feeds its result back into later work: future sessions mount the memory store, with read-only access. It also sets a schedule, running the process every night from cron.